**What kinds of projects suit Modern Minimalist, the grayscale theme in Anthropic's theme-factory skill?**

The theme's file in the anthropics/skills GitHub repository lists five uses under the heading "Best Used For": tech presentations, architecture portfolios, design showcases, modern business proposals and data visualization. Two of these, architecture portfolios and design showcases, involve displaying design work. Tech presentations and modern business proposals cover slides and business documents, and data visualization completes the list. These five are the theme file's own recommendations for where Modern Minimalist works best, so an architect assembling a portfolio or a team preparing a tech presentation falls within its suggested uses.